# Code review: extracting a workspace module for the Anthropic Terraform provider

A pull request moves a workspace into a new child module, switches its type, and adds `.terraform.lock.hcl` to `.gitignore`. It contains this block:

```hcl
moved {
  from = anthropic_workspace.research
  to   = module.team.anthropic_beta_workspace.research
}
```

**Comment 1: the type change.** A `moved` block tells Terraform that a resource has a new address, and it is the right tool for relocating the workspace without archiving it. It can't change the type, though. This plan will stop with `Unable to Move Resource State`. Keep the type the same in the move, and handle the switch to `anthropic_beta_workspace` with the steps on that resource's Terraform Registry reference page.

```hcl
moved {
  from = anthropic_workspace.research
  to   = module.team.anthropic_workspace.research
}
```

**Comment 2: the module's provider source.** The new module has no `required_providers` block. Terraform will look for `hashicorp/anthropic`, and `terraform init` will fail. Each module that uses the provider's resources or data sources declares the source itself:

```hcl
terraform {
  required_providers {
    anthropic = {
      source = "anthropics/anthropic"
    }
  }
}
```

**Comment 3: the lock file.** Please take it out of `.gitignore` and commit it. `terraform init` picks the newest provider release and writes that choice to `.terraform.lock.hcl`. With the file committed, all machines stay on one release until somebody runs `terraform init -upgrade`.

**Comment 4: a guard.** A mistaken plan must never archive this workspace, so add `lifecycle { prevent_destroy = true }` to it. If the team later wants Terraform to stop managing a resource while leaving it alive, use a `removed` block with `lifecycle { destroy = false }`.